**Leftover `workspace-<sandbox-name>` volumes**

A `workspace-<sandbox-name>` volume stays behind when its sandbox was deleted before the owner references were updated to `v1beta1`. Check for these after reinstalling the self-hosted Claude Managed Agents sandbox chart on GKE by comparing two listings:

```bash
kubectl -n cma get pvc
kubectl -n cma get sandboxes
```

Delete only the `workspace-<sandbox-name>` volumes whose sandbox isn't listed. Deleting a volume permanently deletes its files.